One good-looking prediction has made a computational chemist suspicious, because he can't tell whether it would survive a rerun or whether the designed protein folds properly alone. The Robustness section, number 4 in the binder-gauntlet dossier template from Anthropic's life-sciences GitHub repository, collects the relevant checks for de novo miniprotein binders. Per design, it reports pose persistence across seeds and models, expressed as the contact-persistence fraction and the pose RMSD spread. It gives the self-association co-fold result, which predicts the binder paired with itself, and the monomer refold pLDDT/RMSD for the binder on its own. For the lead designs, the section adds proposed binding-dead mutant(s), variants meant to lose binding, together with their re-predicted scores.